**Q: So I've got way more research than this slide template has room for. What does the Pitch Agent's pitch-deck skill suggest doing with the overflow?**

A: Its content mapping reference, `slide-templates.md` in Anthropic's anthropics/financial-services repository, lists four options for the case where source material holds more data than the template accommodates. You can include the most relevant or most recent data points. You can summarize or aggregate where that is appropriate. Footnotes are another route, added to reference the additional data that is available. The fourth option is to recommend expanding the template, and it comes with a condition: it applies if the data is critical.